Greeting card verses have no right answer, and the founder of a card-writing app built on the Claude API has no tests, rubric or checker. He still wants a smaller bill.

With no outcome check, free wins (changes such as prompt caching that cut spend without lowering quality) can be applied and measured on cost only. A manual before/after spot-check of a handful of real answers can gate them. That spot-check never clears a tradeoff such as lower effort or a cheaper model, so those remain unapplied proposals. Inventing a grader to fill the gap is the wrong fix.

A cost-only effort sweep is still worth running. It uses the same matrix of tasks and effort settings as a normal sweep, minus the pass-rate column, and lays each task's outputs at each setting side by side. That puts in front of him what he needs to judge quality himself.